**Return type of `client.Files.Download` in C#?**

Awaiting it gives you an `HttpResponse`. The Anthropic C# SDK uses that type for its binary-response methods, which cover Claude API responses that shouldn't necessarily be parsed, non-JSON data being the typical case. The request side follows the SDK's usual pattern: build a `FileDownloadParams`, found in the `Anthropic.Models.Files` namespace, set its `FileID`, and pass it in.

```csharp
using System;
using Anthropic;
using Anthropic.Models.Files;

AnthropicClient client = new();

FileDownloadParams parameters = new() { FileID = "file_id" };

var response = await client.Files.Download(parameters);

Console.WriteLine(response);
```

Swap `"file_id"` for the ID of the file you want. This differs from a method such as `client.Messages.Create`, where the SDK deserializes the response into a `Message`.